Lena keeps a lookup table that turns API error codes into help text for her company's internal Claude assistant, which is built on the Anthropic Python SDK. Unknown codes fall through to a generic "something went wrong" message, and she wants to bring the table up to date after a month of upgrades.

Five codes added across three December 2026 releases belong in it:

| Error code | SDK version | Date |
|---|---|---|
| `mcp_server_name_invalid` | 2.21.0 | 2026-12-14 |
| `organization_mcp_servers_disabled` | 2.23.0 | 2026-12-18 |
| `organization_media_urls_disabled` | 2.23.0 | 2026-12-18 |
| `schema_compilation_rate_limit_exceeded` | 2.23.0 | 2026-12-18 |
| `cmek_not_approved` | 2.24.0 | 2026-12-21 |

The last one, `cmek_not_approved`, was added to message creation, so the code path that creates messages is where Lena should handle it. An SDK at version 2.24.0 or later includes all five.